**Q: I'm new to this. After I open the second WebSocket for Zoom RTMS, the media one, what am I supposed to send first? I'm on Video SDK and don't have a meeting UUID, if that matters.**

Send the media handshake request, `msg_type: 3`, as soon as the socket opens. The RTMS lifecycle guide in the partner-built Zoom plugin (anthropics/knowledge-work-plugins) shows it carrying `protocol_version: 1`, `meeting_uuid`, `rtms_stream_id`, `signature`, `media_type`, `payload_encryption` (false in the guide's example) and a `media_params` object with per-media settings. On Video SDK the field is still named `meeting_uuid`, and you put your `session_id` in it.

```javascript
mediaWs.send(JSON.stringify({
  msg_type: 3,
  protocol_version: 1,
  meeting_uuid: idValue,        // meeting_uuid or session_id
  rtms_stream_id: streamId,
  signature: signature,
  media_type: 9,                // Audio + Transcript
  payload_encryption: false,
  media_params: { /* audio, transcript */ }
}));
```